**Q: I always `cd` into the original project before resuming a Claude Code session, since otherwise my project's custom agent vanishes with no message. Do I still need that habit?**

That behavior belongs to versions before v2.1.216. Back then, the agent lookup covered only the directory you resumed from, so a project-scoped agent was lost on any resume from another directory, and Claude Code silently continued as the default agent.

From v2.1.216 on, Claude Code searches the session's original directory first, provided you have trusted that workspace, and then the directory you resume from. If it still finds no agent by that name, it warns that the agent is no longer available and continues with the default tools, without the agent's tool restrictions.